A supervising analyst reads a line saying that management warned about tariffs and wants to trace it in one click, just as he would a revenue figure. The report template of S&P Global's earnings-preview-beta skill requires that link. Every factual claim in the report body, numeric or qualitative, is wrapped like this:

```html
<a href="#ref-N" class="data-ref">CLAIM TEXT</a>
<a href="#ref-25" class="data-ref">management flagged tariff headwinds</a>
```

The `ref-N` ID must match a row in the report's Appendix table. The rule covers narrative text, bullet points, table cells and blockquotes, while chart axis labels and tooltips are exempt. IDs are assigned in sequence as the report is written (`ref-1`, `ref-2`, ...). When the same underlying claim appears twice, both mentions share one ID. For a qualitative statement, the link wraps the key phrase.